**Reading a user's log file versus running a simulation**

Two jobs come up in a Claude API application that offers both Anthropic's sandbox and its own shell tool. Opening a log file on the user's machine requires access to the local system, so it belongs to the client-provided execution tool, such as bash. Running a numerical simulation that touches nothing local is general-purpose computation, and the tool for that is Anthropic's `code_execution`, which works in the sandboxed environment.